**`limit` on List Service Account Workspace Members**

`limit` is an optional numeric query parameter of List Service Account Workspace Members, a beta organization endpoint of the Claude API. It sets the number of results per page. The default is 20, the minimum is 1 and the maximum is 100. This request asks for pages of 50:

```
GET /v1/organizations/workspaces/{workspace_id}/service_accounts?limit=50
```

Further pages are reached with the `next_page` cursor.